BAA coverage for unified Claude, Claude Code cloud sessions, cloud scheduled tasks, and Remote Control begins only when an Owner has the feature turned on and the right organization setting is already in place. BAA stands for Business Associate Agreement, the agreement between an organization and Anthropic. The required setting, available on Claude Enterprise plans, is the unified HIPAA configuration. Applying it is not enough to start using these features, because it switches none of them on.